**`MCP_PUBLISHER_VERSION` and the fix for "invalid audience"**

`MCP_PUBLISHER_VERSION` is the environment variable that selects which release of the `mcp-publisher` tool a GitHub Actions workflow downloads when publishing to the MCP Registry (in preview). The example workflow sets it at job level:

```yaml
env:
  MCP_PUBLISHER_VERSION: v1.8.1
```

If publishing fails with "invalid audience", the binary is too old for the registry deployment. Update the variable to a compatible release, then rerun the workflow. Choose the new release tag deliberately, and do not switch to the mutable `releases/latest` URL.